**Q: I figured that if a safety classifier blocks a request, the backup is an equally strong model that I get to pick. Is that how self-hosted Claude Managed Agents works?**

Neither part holds. Anthropic picks the fallback model, and it might be less capable than the one your agent names.

The mechanism is called server-side fallback: when a safety classifier declines a request, another Claude model can answer it. It exists only with the `anthropic` inference provider (the Claude API). There, your server requests it by default, with one exception: agents that pin a region. On every other provider, a declined request ends the turn with a refusal.

Expect no notification either, because no event reports that a fallback took place.